Some Kubernetes nodes cannot run gVisor, and cannot run Kata either. An operator of self-hosted Claude Managed Agents who has such nodes can still start sandboxes, by setting them up as ordinary containers with no sandboxed runtime. The runtime used in that arrangement is the standard one for containers, named `runc`. It comes with a cost: agents' commands then share the node's kernel.